Mythos is named in four Claude system cards, which are documents that describe Claude models in detail. One covers Claude Mythos Preview alone, at https://www.anthropic.com/claude-mythos-preview-system-card. The other three are shared with the Claude Fable model of the same version number: Claude Mythos 5 with Claude Fable 5, Claude Mythos 5.1 with Claude Fable 5.1, and Claude Mythos 5.2 with Claude Fable 5.2.